The payroll-prep skill in Anthropic's small-business plugin sets three rules for how Claude presents and reviews a payroll run. Each flag, meaning an anomaly Claude found such as a missed punch or an overtime spike, is attached to the person it affects and is not buried in a summary. Flags are reviewed with the owner individually, "One decision per person per issue," and never as a batch. The comparison with the prior pay period is never skipped, since the skill calls a large move with no explanation the most useful warning available.